The LogMeIn Resolve connector for Claude helps technicians cut alert noise, according to its Claude marketplace listing. Working from Claude, a technician can review which alerts are firing in Resolve, a remote monitoring and management platform, spot the pattern among them, and acknowledge them in bulk. The connector's tools include `acknowledge_alerts`.